**The Claude Code diff mod compared with the built-in diff panel**

Claude Code's diff mod implements the `/diff` pane as a plugin and generally runs git when the built-in panel would. A fetch is one round of reads that fills the pane. The two differ, or agree, as follows.

| Topic | Built-in panel | diff mod |
| --- | --- | --- |
| `--shortstat` | Runs it first, or in the same git after a short listing of that base | Runs it only after a listing too long for the host to return whole |
| Dating a moved file | Uses the change time | Uses a `git status` at the pane's first fetch |
| After a slow fetch | No wait | Waits before the next triggered fetch |
| `Read` deny rules | File left out, counted as read-denied | Same |
| Uncheckable rules | File left out, counted as not shown | Same |

Once a listing has overflowed, later fetches of that base in the mod begin with `--shortstat` and list files only if it counts 500 changed files or fewer.

The mod reads the working tree only for an open pane after a landed edit or a shell command that ran, or just before a pane opens. Besides the `git status`, its other extra read comes from an open nobody asked for: if the first fetch didn't open the pane, it fetches again after a later edit or command lands, and once more when one landed during a fetch.

The wait applies when a fetch's reads, hunks excluded, exceed 150 ms. The next fetch caused by an edit, a command or a moved HEAD is then held that long, capped at 30 seconds. A fetch that read nothing because git timed out brings at least 10 seconds, doubling per consecutive timeout up to a minute.

The mod's ask button attaches files of the repository shown, and says a file that may lie elsewhere can't be attached.